**Weird one: a subagent that failed ten minutes ago now shows as running in my task list, same ID and all. My Agent SDK task events say the same. Is that a bug?**

That is expected if the subagent was resumed. In Claude Code, resuming a subagent starts a new run of the agent under the same agent ID. A subagent that had already failed or completed therefore appears as running again, both in the task list and in the Agent SDK's task events.

A resume can happen when Claude sends the finished subagent a message with the `SendMessage` tool. If your code tracks task events by ID, allow for an agent moving from failed or completed back to running.